**Avoiding the double-buy**

With 38 units on hand and a target of 258, an order of 240 ignores the 160 units already inbound from a 3/2 order. Subtracting both leaves 60, which rounds up to 2 cases of 40, or 80 units. The owner is also told that a wrong inbound figure would alter the result and should be flagged. These illustrative numbers show how Anthropic's inventory-planner skill, in the small-business plugin, guards against the classic double-buy, in which one item is ordered twice three weeks apart, typically just after a stockout scare.